Developers who must keep `ANTHROPIC_API_KEY`, `ANTHROPIC_AUTH_TOKEN`, or `apiKeyHelper` can't work on a computer whose managed settings contain `forceLoginOrgUUID`, because Claude Code refuses to start a session with any of the three there. The keys aren't required for a gateway set on the **Connection** page of the Enterprise Admin Console, so one fix is removing them, including any `apiKeyHelper` in managed settings. When a key is still needed, the administrator names the organization in `allowedAdminConsoleOrgUUIDs` instead, on Claude Code 2.1.336 or later.